Edits, review submissions, discarded pending edits and credential changes on an organization's MCP directory listing share one activity type in the Claude Compliance API feed (`GET /v1/compliance/activities`). They are told apart by `action`, whose values are `credential_cleared`, `credential_rotated`, `credential_set`, `edited`, `pending_edit_discarded`, `submitted` and `unspecified`. More values may be added later, so code that parses the field should tolerate ones it doesn't recognize. The shared activity type is `mcp_directory_server_updated`.